Writing a project brief for a school-bus routing company, an engineer has two blanks to fill about letting a delay-reporting agent sign in to an MCP server as itself: how to switch the capability on, and what becomes of session transcripts.

The capability is workload authorization grants, part of Claude Managed Agents. It is in beta on the Claude API and is not open by default; the organization applies at claude.com/form/workload-authorization-grants. Requests carry the beta header:

```
anthropic-beta: managed-agents-2026-04-01
```

As for data, the feature isn't eligible for zero data retention (ZDR). The one exception is self-hosted Managed Agents under Legacy ZDR. Sessions are stateful resources, which means a transcript remains until someone deletes it. If the routing team wants old transcripts gone, deleting them is a step that the brief should assign.